Export-controlled data, including data under ITAR, stops the work before a sourcing package is even put together. Waiting until the moment of sending would be too late under this rule, which reads "blocking gate before assembly, not before sending." The package in question is the request for quote that goes to alternate suppliers after a vendor has caused a defect, and the rule comes from the `supplier-escape-to-alternate-source` skill in Anthropic's Claude for Manufacturing plugin.